A startup's chief technology officer is torn between running a freely available model in-house and paying a provider to describe millions of uploaded files. She looks for a company that weighed both paths.

Scribd, Inc. did. According to Anthropic's case study, it initially explored other options, including open source alternatives, and ultimately chose Claude for its combination of quality, cost-effectiveness and scalability. John Strenio, a Data Scientist on Scribd's Applied Research team, explained the decision: “Claude was the right mix of everything.” He added, “It was competitive in our experiments, and from the data scientist’s perspective, one of the big factors was the ability to perform a large volume of inference in a very short amount of time.” Inference means running the model to produce outputs. These are Scribd's assessments, and the case study does not name the Claude model version tested.